A lapsed customer who complains privately and then receives another sales message may take the grievance public as a review. To prevent that, a complaint in reply to re-engagement outreach ends the sequence, and the case moves to the `review-reputation` or `ticket-deflector` skill. Caution applies from the start as well: silence often has a cause, so the opening message sincerely asks what happened and makes no pitch that would validate the customer's decision to withdraw. Both rules come from outreach-composer, a skill within Anthropic's Small Business plugin.